**Message Batch result types and their billing**

A result type is the label on the outcome of a single Messages request once its Message Batch has ended in the Claude Message Batches API. Four exist. `succeeded` carries the message. `errored` means an error stopped a message from being created. `canceled` means the user canceled the batch before the request was sent to the model, and `expired` means the batch's 24-hour expiration came first. Anthropic doesn't bill you for requests labeled `errored`, `canceled` or `expired`.